A sales lead at a logistics software company has a happy customer and a page of notes, and she wants to turn them into something prospects can read. The case study template in the `content-creation` skill, from Anthropic's marketing plugin in the anthropics/knowledge-work-plugins repository, begins with a title pattern: "[Customer] achieves [result] with [product]". A snapshot follows in a sidebar or callout box, listing customer name, industry, company size, product used and key result. The challenge describes the problem the customer faced, and the solution explains what was implemented and how. Results are quantified outcomes with specific metrics, so she needs numbers from her notes. A customer testimonial supplies the quote. The piece closes with a call to action (CTA) to learn more, get a demo or read more case studies.